**Q: I'm new to this. People keep saying "prompt injection." What would that even look like when I'm just using Claude Code on some repo?**

Picture a repository whose README contains unusual instructions. While working in that repository, Claude Code might read the README and incorporate those instructions into its actions in ways that the operator didn't anticipate. That is prompt injection: instructions embedded in content that the agent processes end up influencing its behavior. It's possible because Claude Code generates its actions dynamically from context and goals instead of following predetermined code paths. A README is only one carrier, since files, webpages, and user input can all influence the agent's behavior.